**Q: General principles for dose modification in the clinical-trial-protocol skill: what do they cover?**

Five points, which Anthropic's clinical-trial-protocol skill (anthropics/healthcare repository) has Claude write in protocol Section 6.2 when the intervention requires dose modifications. First is when to hold the intervention, typically for Grade 3-4 toxicities. Second is a maximum hold duration that the protocol must specify, with the example "Hold up to 4 weeks for toxicity resolution". Third is how many levels the dose can be reduced. Fourth is the re-escalation policy, stating whether the dose can be increased after a reduction; the typical answer is no. Last come the permanent discontinuation criteria, meaning the conditions that require stopping the intervention for good.